"Restrict verified-domain connectors to your enterprise" is a Claude Enterprise plan setting that controls which Claude accounts can link services such as Gmail and Slack through connectors. While it is on, a Claude account outside the Enterprise organization cannot connect a supported service using an email address on one of the organization's verified domains. The goal is to keep company data out of personal Claude accounts. It guards against accidental connections and does not replace data loss prevention. If a service doesn't share the account's identity, Claude can't run the check and the connection goes through.